Bidders in a live online auction ask about lots seconds before the hammer falls, so the auction house's helper sends `speed: "fast"` with its Messages API requests to Claude Opus 5.5. The helper runs on several platforms, and a related agent lives in Claude Managed Agents.

That setting is fast mode, and the move to Claude Fable 5.2 treats each deployment differently:

- Where fast mode is listed for Claude Fable 5.2 on the platform or hosting option, `speed: "fast"` stays, and cost is re-baselined against fast mode prices.
- On any other platform or hosting option, and in Claude Managed Agents, `speed: "fast"` is removed.
- Claude in Microsoft Foundry is the exception. For deployments hosted on Anthropic, the developer removes `speed: "fast"` and sends requests to a `claude-fable-5-2-fast` deployment.